**Q: Is there a way to pay more and have Claude write its answers faster? Or does the API speed things up automatically when it can?**

A paid option exists, and you have to ask for it. Fast mode is a Claude Platform feature that delivers up to 2.5x higher output tokens per second than standard speed, meaning the response text is generated more quickly. It is billed at premium pricing and works only on supported Claude models, such as Claude Opus 5.5.

Fast mode is opt-in. On the Messages API, a request opts in by setting `speed: "fast"`. Treat 2.5x as a ceiling: the figure is "up to", so it doesn't describe every request. Before you enable it, confirm that your model has fast mode on your platform and whether it needs a beta header.